Tool descriptions are among the fields that the Claude API tool search tool looks through when Claude needs a tool, so their wording affects what gets found. Names and descriptions should be clear and descriptive. Descriptions should also include keywords that match the way users describe their tasks. After launch, monitoring which tools Claude discovers provides the evidence for refining those descriptions.